Priya handles software spending for a marketing agency. Account managers have begun asking Claude questions during their Claude Academy courses, and she is searching for the new line item so she can budget for it.

She won't find one. "Claude in Academy", the organization setting that lets members ask Claude about what they're learning and use the diagram and quiz tools in lessons, has no separate charge. A question asked in Claude Academy counts toward that member's normal Claude usage, the same as a chat message. An account manager who asks ten questions during a lesson is drawing on the same usage as when chatting with Claude.

One condition matters for Priya's budget. If the agency has usage credits turned on, its existing monthly spend limits apply to these questions too, so those limits are the figures she should review.